Lena's Java code builds launch parameters, a transport and a client object by hand each time it talks to a tool server, and as a Spring developer she would like the framework to do that wiring. The Spring AI MCP Client Boot Starter is the alternative to creating an `McpClient` manually for a Model Context Protocol (MCP) server.

She creates a new boot starter application and adds this dependency:

```xml
<dependency>
    <groupId>org.springframework.ai</groupId>
    <artifactId>spring-ai-starter-mcp-client</artifactId>
</dependency>
```

The artifact ends in `-client`; the similarly named `spring-ai-starter-mcp-server` is the one used to build a server. With the dependency in place, she points the property `spring.ai.mcp.client.stdio.servers-configuration` at her `claude_desktop_config.json`, and auto-configuration creates the MCP clients from that file when the application starts.